A data engineer's Model Context Protocol (MCP) tool works on a large analysis that builds up over many steps. Resending all of it with each call is impractical, so she is tempted to keep a stream open and let the server remember everything.

The design principles of SEP-2575, "Make MCP Stateless", created on 2025-06-18, offer a middle option first. If a fully stateless exchange is not practical, references to state should be passed in every request. For her tool, each call would include something that points to the stored analysis. Stateful logic and long-lived streaming connections are the last resort, acceptable only when no simpler alternative exists to solve a critical use case. Because a reference solves her problem, the open stream is not justified. The Final SEP is historical; exact requirements are in the current MCP specification.